For nearly two weeks, a build-systems team has let Claude's diagnoses run on trial. The channel was quiet, only four alerts fired, and the rotation lead asks whether the trial can end.

This trial is the shadow period in Anthropic's On-Call Kit: diagnoses post to a review channel and are graded daily while humans respond as normal. The canonical exit bar lives in `eval/replay.md`, and other files defer to it. Exit rests on evidence, not the calendar: a run of consecutive diagnoses judged helpful by the humans who handled those incidents (the template placeholder reads ≥{{10}}), with zero 🚫 Harmful grades at any point.

Two weeks is the maximum before a mandatory review, which ends in extend, fix or abandon. A quiet channel that produced only a handful of alerts extends rather than promotes on a tiny sample, so this team extends.